Getting from an empty project to an artifact that a user can view in claude.ai takes four required stages and one optional one. A frontend repo is first set up by `scripts/init-artifact.sh`, and the code it generates is then edited into the artifact. Next, `scripts/bundle-artifact.sh` packs everything into one HTML file, which is shown to the user. Testing comes last and may be skipped. This five-step sequence is the workflow of web-artifacts-builder, a skill in Anthropic's anthropics/skills GitHub repository.

```bash
bash scripts/init-artifact.sh <project-name>   # step 1
bash scripts/bundle-artifact.sh                # step 3
```